# Themes and output styles in Claude Code plugins

Two kinds of plugin component change how Claude Code presents itself: color themes and output styles. A user finds both in the pickers that list their own themes and styles.

A **theme** is a JSON file stored as `themes/<slug>.json`, written in the same custom theme format that users put in `~/.claude/themes/`. The `/theme` picker lists it under the `name` inside the file. This file, `themes/dracula.json`, starts from the dark preset and changes the prompt accent and the error text:

```json
{
  "name": "Dracula",
  "base": "dark",
  "overrides": {
    "claude": "#bd93f9",
    "error": "#ff5555"
  }
}
```

A plugin's theme is read-only. A user who edits it in `/theme` ends up with a copy in their own themes directory, and the edit goes into that copy.

An **output style** is a Markdown file at `output-styles/<name>.md` in the custom output style format, with `name` and `description` in its frontmatter. The `/output-style` picker shows it as `<plugin>:<name>`.

## Manifest keys that take over from default locations

The plugin manifest, `.claude-plugin/plugin.json`, can override where these components come from. Setting `experimental.themes` replaces the scan of `themes/`, and setting `outputStyles` replaces the scan of `output-styles/`. Neither adds to the folder's contents.

Monitors, the background shell commands whose output reaches Claude as notifications, behave similarly. Their entries normally form a JSON array in `monitors/monitors.json`. When `experimental.monitors` is set, either to that array inline or to a JSON file path, Claude Code reads it in place of the default file.